Gwendolyn, a finance analyst, compares the spending figure her tenant administrator sent from Claude for Government with the agency's invoice and finds they don't agree. She also notices that one organization has many requests but little spend attached.

The numbers came from the **Analytics** page in the tenant admin portal, which is in beta, and its columns cover different things. **Estimated spend** includes only usage on self-managed tiers, and it is calculated before any discount in the agency's agreement. It is an estimate and not the invoice, so a gap against the bill is not by itself an error.

**Requests and tokens** are broader: they count usage on both Anthropic-managed and self-managed tiers. An organization that runs mostly on Anthropic-managed tiers can therefore show heavy request counts with a small estimated spend.